A game studio has dozens of Slack channels, and its tools engineer, Marisol, wants Claude to have the same repositories and Plugins available in all of them. Repeating the work once for each channel would take her the afternoon.

In Claude Tag, that access is collected in a Bundle, which holds Plugins, repositories, credentials and domains. The beta Claude Tag API's Attach Bundle endpoint connects a Bundle to either a Slack channel or a Slack workspace:

```
POST /v1/organizations/claude_tag/bundles/{bundle_id}/targets
```

The choice between the two sets the reach. A Bundle attached to a workspace can be used in that workspace and in every channel in it, so one attachment to the studio's workspace covers what Marisol needs. The workspace must already be set up. For a Bundle meant for one team's channel, she would attach it to that channel instead.